**Q: How do I force Claude to check the internet instead of answering from memory?**

Say so in your prompt. In the Claude apps, including the phrase "Search the web" or "Use web search" in your message is the way to make sure Claude uses its web search feature. For example: "Search the web for upcoming meteor showers." The feature has to be available first. You need a supported model, such as Opus 5.5, Sonnet 5.5 or Haiku 4.5, and on a Team or Enterprise plan an Owner or Primary Owner must have enabled web search for the whole workspace in Organization settings > Capabilities. If your chat window has the toggle, turn on "Web search" under the "+" button as well.